**`application` vs. `passthrough` on Claude API user profiles: how do I pick?**

Look at how the end customer reaches Claude. If they use your product, the `access_type` of their user profile (the record that identifies one end customer's traffic) is `application`. That's the default, set when you leave the field out. If the customer is a company that buys API access from you, such as through your gateway, the value is `passthrough`, and you have to send it yourself. With the Python SDK:

```python
client = anthropic.Anthropic()

profile = client.user_profiles.create(
    access_type="passthrough",
)

print(profile.id)
```

For a customer who uses your product, drop the `access_type` argument.